Asked how slow a gardening-calendar assistant is right now, its developer is tempted to type a figure from memory at the top of the speed report for the Claude API workload.

The report's "today's speed" entry comes from logs. Where logs don't have it, the entry reads "not measured yet". A timed run then measures the current speed beside each change, since latency varies with traffic load and time of day and older numbers make poor comparisons.

The section on assumptions lets a reader judge those figures. It records the scope, which wait is meant and at what percentile, the quality bar, the cost limit, the platform, and where and when the baseline was measured. It also notes which reference pages were opened and when.